Out of habit, Lucía copies an existing branch of her Python tool router when she adds a tool that bundles several requests from Claude on Amazon Bedrock. Her other branches unpack the input with two asterisks, so the new one does too, and the bundled call fails.

The new tool is a batch tool, `batch_tool`, which invokes multiple other tools, and it is the exception in her `run_tool` dispatcher. Other tools receive their input through the splat operator (`**`). The batch handler receives `tool_input` directly, since it needs to handle the raw input structure:

```python
elif tool_name == "batch_tool":
    return run_batch(tool_input)
```

The handler shows why. It takes a single parameter and reads the `invocations` list out of it:

```python
def run_batch(tool_input):
    batch_output = []
    for invocation in tool_input["invocations"]:
        tool_name = invocation["name"]
        args = json.loads(invocation["arguments"])

        tool_output = run_tool(tool_name, args)
        batch_output.append({"tool_name": tool_name, "output": tool_output})

    return batch_output
```

Lucía removes the asterisks from that one branch and leaves the others unchanged.